A founder reviewing interim competitor findings sees two holes but has a meeting tomorrow and wants the analysis to proceed anyway. In the asset-comps skill from Anthropic's anthropics/life-sciences repository, that choice is hers. Once the user continues past the Research checkpoint, Claude updates `waypoints/progress.json` to `current_phase="synthesis"` with any gaps recorded, and the user's answer decides even if gaps remain.

Had she left the job running with nobody to answer, a fixed rule would apply. On an unattended run, the skill stays in `"research"` only while Level 1 coverage is under 100% or Level 2 coverage is under 90%, and the budget allows. On any run, reaching the budget means showing the summary and moving to `"synthesis"` without waiting, with the gaps recorded.